**What does `marketplace_sync_plugin_not_scannable` mean?**

*Got this warning from marketplace validation. We don't even scan plugins. Why is it there?*

The Claude Enterprise Plugins API includes `marketplace_sync_plugin_not_scannable` in a validation report whether or not your organization scans plugins. It is validation's estimate that the plugin's files are too repetitive for the content scan. The scan refuses a version whose files unpack to more than 50 times the size of the archive Anthropic stores for it, a limit that Anthropic can change. A log or data file is often the cause, and removing or shortening it is the fix.

Since validation runs no scan, the warning is only an estimate. Its absence proves nothing either: a scan can end `errored` for a plugin that never received this warning.